**Q: Experienced CAM programmer here, new to scripting Fusion. What API limits around operation order, chain side and stock boundaries should I plan for?**

The CAD adapter reference in the Claude for Manufacturing plugin records several from the live Fusion connector. Operations cannot be reordered through the API, so they must be created in order. Chain side is controlled only through `isReverted`. Stock boundaries have two limits: a stock-contour slot cannot be cleared once it is set, and the setup's virtual stock cannot be selected as a boundary. The reference gives two workarounds for the boundary problem. One is to sketch a circle for the boundary, and the other is this setting:

```
useStockContours = false
```